Before pointing a tool-calling agent at Microsoft Foundry (hosted on Azure), check whether its model reasons between calls there. Ten models are missing from the Azure-hosted list: Claude Sonnet 4.6; Claude Opus 4.6, 4.7 and 5.6; Claude Mythos 5, 5.1 and 5.2; and Claude Fable 5, 5.1 and 5.2. On Claude Models on Google Cloud (Google managed) and Microsoft Foundry (hosted on Anthropic), the same ten have Messages API status Available for interleaved thinking.